**Telling API keys from auth tokens by header name**

*Our metrics label a Claude API call "token" if it has `Authorization` and "key" if it has `X-Api-Key`. Will that keep working on API version `2026-10-21`?*

No. In the Anthropic SDK releases for that version, a key from `ANTHROPIC_API_KEY` or from the client's key option travels in `Authorization`, the header the auth token option already uses. That option is `auth_token` in Python, `auth_token:` in Ruby, `authToken` in TypeScript, Java and PHP, and `AuthToken` in C#.

In Go, the key option that changes is `option.WithAPIKey`. In Java, the change reaches the `anthropic.apiKey` system property and `apiKey` on the `AnthropicOkHttpClient`, `AnthropicOkHttpClientAsync` and `AnthropicBackend` builders.

The header name alone no longer separates the two credentials on these clients. Foundry clients are an exception and send their key in `X-Api-Key`.